A network egress allowlist does not stop a compromised coding agent from moving data out through a service that is already on the list. The attacker also doesn't need to plan each path ahead of time, because the agent can attempt several routes itself, which sets it apart from traditional malware. Anthropic makes both points about data exfiltration in "The enterprise guide to securing coding agents."